An engineer building a database migration agent on Claude Sonnet 5.5 wanted top quality with no pause before the first action. He raised effort to `max` and kept this field in the request:

```json
"thinking": {"type": "between_tools"}
```

The Claude API answered with a 400 error.

The two settings conflict. Effort is the main control for how much Claude Sonnet 5.5 thinks, and `between_tools` is the thinking type that skips up-front thinking. The model accepts `between_tools` at `low`, `medium` or `high` effort, and rejects it with a 400 error at `xhigh` and at `max`. Up-front thinking therefore cannot be switched off at those two top levels.

He has two ways out. He can keep `between_tools` and lower effort to `high` or below, or he can drop `between_tools` and use adaptive thinking at `xhigh` or `max`, levels best reserved for work with a measured quality gain.